For a podcast show-notes generator, a developer tags each request to Claude with an identifier for the studio that asked. One day she pastes in an ID copied from an old spreadsheet, the request to Claude Models on Google Cloud (Google managed) succeeds, and she concludes that the ID is still good.

That conclusion is unsafe. The tag is a user profile ID, which attributes a request to one end customer. On Claude Models on Google Cloud (Google managed) and on Amazon Bedrock, a request can succeed without confirming that the ID matches one of your user profiles.

Two rules follow. Send only the IDs of user profiles that you created, taken from your own records of those profiles. Send them only from the Google Cloud projects or AWS accounts that you linked to the organization that creates your user profiles.